Someone who wants a Claude artifact to run in a separate window, carry its own icon, and work with the operating system on a Mac, Windows, or Linux computer can't get that from a browser. Choosing "Add to Home Screen," "Add browser shortcut," or "Add to Dock" there creates nothing more than a shortcut. Web and mobile don't offer installed artifact apps either. The way to build and share a custom desktop app from an artifact is the beta feature in Claude Desktop called Install as app, and operating system access works only after the user explicitly permits it.